**When an installed plugin's skill isn't available to run**

Installing a Claude Code plugin yields a runnable skill only when three conditions hold together. The plugin has to appear as enabled in your settings, which also record the marketplaces you added. Its files have to be under `~/.claude/plugins/`, the place Claude Code keeps fetched and installed content. And it has to have been loaded, which occurs when a session starts or when plugins are reloaded. These checkpoints are known as the settings, disk, and session layers.